**Paths with no resolvable destination**

Symlinks that point back to each other in a loop leave a path without any final location on disk. When Claude Code can't trace a path to its end, for that or a similar reason, it refuses the file operation and returns the reason to Claude as the tool result. From v2.1.280 on (earlier versions lacked it), that reason is `where it leads on disk could not be determined (a link on the way could not be examined, or the links do not resolve)`.